**Auto mode and the `--enable-auto-mode` flag**

Auto mode in Claude Code saw two changes in version 2.1.111, dated April 16, 2026. First, it became available to Max subscribers when they were using Claude Opus 4.7. Second, it stopped requiring the `--enable-auto-mode` flag. The availability change was tied to both conditions together: the Max plan and Opus 4.7 as the model.